Last quarter, a program manager at an online retailer watched projects stall for reasons nobody had written down. Before committing to new dates, Owen wants a systematic way to find everything each item is waiting on.

The roadmap-update skill in Anthropic's Product Management plugin tells him to look across five categories of dependency. A technical dependency exists when Feature B requires infrastructure work from Feature A. A team dependency means the feature needs work from another team, such as design, platform or data. An external dependency is a wait on a vendor, partner or third-party integration. A knowledge dependency arises when research or investigation results are needed before starting. A sequential dependency means Feature A must ship before Feature B can start, because of shared code or user flow.

Owen checks every roadmap item against all five.